Is there a toggle to flip before a Messages API call or a Claude Managed Agents session can handle a photo? No such step exists, whichever Claude model the developer picks. Both APIs treat image understanding as permanently enabled, and the whole model lineup supports it. The feature behind this is called vision, marked "Always on" for each of the two APIs. What can vary is the hosting platform: Amazon Bedrock, for example, accepts base64-encoded images only.